Plain mid-conversation `role: "system"` messages, which append instructions with system-prompt authority, require no beta on Claude Fable 5.2 in the Claude API. Two extensions do. The `clear_at` field, which makes a system message turn-scoped, uses beta `mid-conversation-system-clear-at-2026-08-21`. The tool-change blocks `tool_addition` and `tool_removal`, which announce or withdraw a tool, use beta `mid-conversation-tool-changes-2026-07-01`. A message like this one works without either:

```json
{"role": "system", "content": "Primary working directory: /repo/worktrees/x (was /repo)"}
```